**`scopes_supported` in Authorization Server Metadata and `offline_access`**

The `scopes_supported` field of the Authorization Server Metadata tells a Model Context Protocol (MCP) client whether the server follows the `offline_access` convention, in which clients use that scope to request refresh tokens explicitly. Under SEP-2207, created 2026-02-04, the client checks whether `offline_access` is listed there and adapts its behavior to the result. When the scope is listed and the client wants a refresh token, it MAY add `offline_access` to the scopes from the resource server before making its authorization request.